Tool execution in Claude Managed Agents happens in one of two places, and the environment decides which. If the environment is `self_hosted`, the developer's own worker executes the agent's tools. In every other case they execute in something Anthropic provisions for each run of the agent, where each run is known as a session. That per-session place is a sandboxed container, and the developer describes the sandbox through an environment config instead of standing it up personally.